Tomás manages Pinterest advertising for a travel gear brand at a small agency. Some of the client's ad groups are doing well and others are lagging, and the client wants to know whether the difference comes from who sees the ads or from where the ads appear.

For that question there is pinterest-ads-audience-placement, one of the 12 read-only skills in Pinterest Ads Optimizer - Automations.app, a plugin listed in the Claude marketplace. The skill diagnoses Pinterest audience and placement performance, and it works from comparable ad group reporting. Audience refers to the people reached, and placement to where the ads show.

Tomás selects "Add to Claude" on the plugin's listing, then uses pinterest-ads-audience-placement with reporting from ad groups that can fairly be compared, since comparable reporting is the basis of its diagnosis.